`ui-toolkit/web`, the Zoom plugin's reference skill for the Zoom Video SDK UI Toolkit in anthropics/knowledge-work-plugins, marks one rule about authentication as required: generate JWT tokens on your server, and never expose the SDK secret client-side. The JWT is the signed token passed to the toolkit as `videoSDKJWT` when joining a session. The skill's own example follows the rule by signing the token inside a Node.js / Next.js API route.